**Estimating the return on cleaning up an old Claude prompt**

How dated the prompt is determines how much a cleanup is likely to return. A prompt carrying only light cruft showed a gap of about 2× in one arm of a measured Claude migration. In the same migration, an extended and heavily outdated prompt yielded a recovery exceeding ten times the gap. These are measured figures, so they should be re-measured on the app's own eval. The cleanup behind both numbers is the prompt audit.